**Why am I getting `UnsupportedMCPValueError`?**

Anthropic TypeScript SDK, beta MCP helpers. `mcpResourceToContent(resource)` throws `UnsupportedMCPValueError`. Cause? Workaround?

**Answer:** The Model Context Protocol (MCP) value you passed is one the Claude API doesn't support. Examples are a resource link or a MIME type the API can't accept. Two helpers raise this error: `mcpResourceToContent()`, which converts a resource for a message's `content`, and `mcpMessages()`, which converts an MCP prompt's messages.

`mcpResourceToFile()` has no MIME type restriction, so when the type is the problem, the resource can still be uploaded as a file:

```typescript
import { mcpResourceToFile } from "@anthropic-ai/sdk/helpers/beta/mcp";

const anthropic = new Anthropic();

// resource came from mcpClient.readResource({ uri })
await anthropic.files.upload({ file: mcpResourceToFile(resource) });
```